To spot declined requests, a gardening-advice app scans replies for phrases like "I can't help with that." The string matching is brittle, and the developer can't tell why a pest-control question went unanswered.

Claude Fable 5.2 runs safety classifiers, and the API response reports their decisions in structured form. A declined request is not an HTTP error: the status is 200. What identifies it is `stop_reason: "refusal"`, accompanied by a `stop_details` object that names the policy area that fired. The app should test `stop_reason` on every Claude Fable 5.2 response, including ones with a success status, and log `stop_details` whenever the value is `"refusal"`. That replaces the phrase list with a field check and shows which policy area was involved.